Stripping a setting out of one session works differently from field to field in Claude Managed Agents (beta). Removing the model is always refused. Removing tools fails while the session still has skills, and removing MCP servers fails while an `mcp_toolset` in the effective tools refers to one of the agent's servers. The system prompt and the skills have no such restriction. For those two, an `agent_with_overrides` object sets `system` to `null`, and `skills` to `null` or `[]`. Python code writes `null` as `None`.